Staff at a property management company confuse two similarly named connectors, so Farah, who deploys settings through Windows Group Policy, decides to give each one a recognizable picture. Her first attempt is the full-size company logo.

In Claude Desktop on 3P, the `icon` string in a `managedMcpServers` entry sets the image shown for that connector. It must be a PNG or JPEG image written as a base64 data: URI, and it can be at most 4,096 characters long. A PNG of 48 by 48 pixels or smaller works well, so Farah shrinks the logo to that size before encoding it.

A second limit matters in her setup. Windows Group Policy holds the whole `managedMcpServers` list in one value of at most 65,535 characters. Every icon takes part of that space, so she keeps all of them small.